**Claude for iOS and Claude for Android: who handles subscription billing**

Claude for iOS and Claude for Android are the Claude mobile apps. When a Claude Pro, Max, or Ultra subscription is bought through one of them, the Apple App Store or Google Play handles the payment. The subscriber manages the payment method and finds receipts in that app store account. The billing steps under Settings > Billing in Claude, such as viewing invoices and updating a card, are for Pro, Max, and Ultra subscriptions purchased on the web.